# Memo: what controls spending when an agent starts workflow runs

**To:** the owner of the research service's costs
**About:** Claude Managed Agents (beta), dynamic workflows under the `multiagent_20261001` type (not available on Amazon Bedrock)

**Why we want the feature.** Our jobs cross-check many sources, which is the kind of many-piece task dynamic workflows suit. The agent writes a program that coordinates many agents, and the server executes it as a workflow run. Those agents can work at the same time, so a long job can finish sooner than it would with one agent taking the pieces in sequence.

**What our code cannot gate.** Our backend never calls an endpoint to begin a run, because none is needed. It sends a `user.message` describing the work, and the agent determines whether and when a run starts. We influence that by stating, in the message or in the system prompt, which tasks deserve a run. Permission policies are no substitute for a spending control here: they govern the tools called by a run's agents and have no say over the start of the run.

**What does cap the cost.** A session budget limits everything the session spends, runs included. It has to be set at session creation; an existing session cannot acquire one. The amount is expressed in cents, so "500" means $5. Runs pause when the session reaches the budget. Raising or removing it resumes the runs that the budget paused, apart from any that an interrupt also paused.

**What editing the agent does not do.** Disabling `workflows` on the agent affects later sessions only. A session takes a copy of the setting when it is created and keeps that copy.